The source address `anthropics/anthropic` identifies the one official Terraform provider from Anthropic (beta). In a configuration it appears like this:

```hcl
source = "anthropics/anthropic"
```

No other provider is official, however similar its name looks. The distinction matters because a Terraform provider executes with the credentials of the person running it, and for that reason a look-alike should never be accepted.